**Where do model and `max_tokens` go in a batch?**

*Ruby SDK, Claude API. Do I set the model once for the whole batch, or somewhere else?*

In a Ruby Message Batch, the message settings go in the `params` hash of each request. A request has two parts: a `custom_id` that labels it, and `params`, which holds the model, the token limit and the conversation:

```ruby
batch = client.messages.batches.create(
  requests: [{
    custom_id: "request-1",
    params: {
      model: :"claude-opus-5-6",
      max_tokens: 16000,
      messages: [{ role: "user", content: "Summarize climate change impacts" }]
    }
  }]
)
```

The model name here is a Symbol, written `:"claude-opus-5-6"` with a colon before the quotes. One limit applies to `params` in a batch: it takes hashes, not `BaseTool` or `BaseModel` classes.